The Contentful Remote MCP App is the app described on the Claude marketplace page for the Contentful MCP plugin. According to that listing, the app makes a user's Contentful spaces accessible to AI agents, enabling the agents to perform content management operations. Tools named on the same page include `create_entry`, `delete_entry` and `create_content_type`.